**We were approved for Enterprise Frontier Safeguards, but now the page reads "Not eligible yet." What happened, and can we reapply?**

**Not eligible yet** appears when Anthropic didn't approve the application or when an approval ended, and the second case matches your situation. If the page in the Verification Portal says when you can apply again, wait until then and click **Apply again**. If it doesn't say, click **Contact support**.

Don't confuse this with **Setup isn't open for this organization yet**, another status for Enterprise Frontier Safeguards (EFS, in beta). That one means you are approved, but the organization you're in can't accept the terms. Clicking **Contact support** is the next step there.